A key limited to deleting within its own organization cannot remove a new projects experience project, or that project's files, held by a different organization. The Claude Compliance API answers with a 403, and the remedy is a key covering just the organization where the project lives. This response has no value in `error.details.error_code`, so recognize it by its message, which begins `Your API key can delete this kind of`.